When SPIRE's OIDC Discovery Provider is publicly reachable, there is no need to hand Anthropic any signing keys for Workload Identity Federation with the Claude API. Given the provider's public URL, Anthropic reads `/.well-known/openid-configuration` there, takes the `jwks_uri` it returns, and retrieves the keys of the SPIFFE trust domain. A federation issuer that works this way is registered in `discovery` mode, as in this example for a production trust domain:

```json
{
  "name": "spire-prod",
  "issuer_url": "https://oidc-discovery.prod.example.com",
  "jwks": { "type": "discovery" }
}
```